Before pricing a subscription, the founder of a screenplay-feedback service needs to know how one request to `claude-opus-5-6` is charged. It stores a craft guide and the script for an hour, and recent notes for five minutes.

When a request mixes prompt cache lifetimes (TTLs), the Claude API finds three positions, measured in tokens. `A` is the last cache hit, or 0 without hits. `B` is the last 1-hour `cache_control` block after `A`, and equals `A` if there is none. `C` is the last `cache_control` block. The charges are cache reads for `A`, 1-hour writes for `(B - A)`, and 5-minute writes for `(C - B)`.

Suppose the guide hits at 12,000 tokens, a new script ends at 40,000, and the notes end at 41,500. That bills 12,000 read tokens, 28,000 1-hour write tokens and 1,500 5-minute write tokens.